**Q: I've been copying 200-line components into my prompt so Claude Code can see them. There has to be a better way?**

There is: type `@` followed by the file path. Claude Code pulls that file directly into context, so you don't paste its contents. The same `@` reference works for whole directories too.

One prompt can reference more than one file, as in this example:

```
the styles in @src/components/Button.tsx look off, check against @docs/design-system.md
```

Here Claude gets both the component and the design system document without any copying. If you don't remember the path, type `@` and press Tab, and autocomplete shows every file in reach.